**`session.status_idle` in Claude Managed Agents**

`session.status_idle` means that the agent in a Claude Managed Agents session has stopped working and is awaiting input. It covers three situations. The agent may be waiting for a `user.message` in order to continue. It may be blocked until it gets a `user.custom_tool_result` or a `user.tool_confirmation`. It may also be paused because the session's budget cap was reached. The event has a `stop_reason` attached, which gives more information about why the agent stopped.